The polling process, which polls for work, is where a move from Anthropic's hosted Managed Agents service to a self-hosted server begins. Give it the three values that the admin CLI, `cma-server-admin`, printed (shown here for the quickstart address):

```bash
export ANTHROPIC_BASE_URL='http://127.0.0.1:8400'
export ANTHROPIC_ENVIRONMENT_ID='env_...'
export ANTHROPIC_ENVIRONMENT_KEY='sk-ant-oat01-...'
```

Next, start it with `histchars`, `HISTFILE`, and `INPUTRC` set. Last, apply the production changes (one container per session, the work item's secret, a reachable server address) and check each session's image against the custom-image requirements. Session containers never get the environment key.